**Questions and answers on The Enterprise AI Transformation Guide for Life Sciences**

*Who offers the guide, and what does it cover?*
Anthropic offers it. The guide is a playbook that proceeds step by step through AI governance, the selection of pilots, and scaling in regulated science.

*Whose results appear in it?*
It includes results from FutureHouse, Garvan Institute, Bluenote and Biomni.

*What does Anthropic say about compliance in this field?*
On its Life sciences AI adoption index page, Anthropic points to frameworks like GxP, 21 CFR Part 11 and the EU AI Act. It states that they "set a compliance bar that most general-purpose AI deployments weren't designed to clear."

*What does the guide offer an organization that has had only isolated wins?*
The part called "Scale impact" addresses that situation. Its aim is to extend AI across discovery, clinical and regulatory work. Readers learn how to structure centers of excellence in which several functions are represented, how to build upskilling programs (hackathons, mentorship and rotations are the examples given), and how to govern AI that can scale.

*How is customer evidence presented?*
"Real results" supplies before-and-after numbers from four organizations. Every example describes the challenge that the organization faced, what it built on Claude, and the outcome that was measured. The measured outcomes span documentation time, analysis speed and submission quality.